**Where each decision is made during Inference hooks setup**

Connecting an AI security server to Inference hooks, a Claude Enterprise feature that holds checked items for an allow or deny verdict, spreads its questions over several screens.

The address comes first. **Configure** opens **Set up endpoint**, where the `https://` **Endpoint URL** is the only input, and **Next** saves it. The signing secret is then revealed for storage. Another **Next** returns to the endpoint dialog, which has gained **Custom request headers** and **Test connection**. Headers are kept by clicking **Save**, and with an endpoint stored the button on the page is labeled **Edit**.

The test answers a narrow question. It sends a synthetic prompt using the form's current URL and headers and reports which verdict came back, so a deny-everything default shows up before enforcement begins. It carries no file frame, and a verdict therefore doesn't demonstrate file inspection or support for large request bodies.

Failure behavior is chosen afterward, with **Mode** under **Failure handling**. An organization that wants inference to stop when no verdict can be delivered picks **Block the request** (fail closed), which also refuses a file in that situation. **Allow the request** is the fail-open choice: requests reach the model uninspected and files proceed.

Neither setting is absolute for files. A file can be refused in some failures regardless of the choice, even with file checks off. In the other direction, if Anthropic can't read whether the organization may use Inference hooks, **Block the request** does not stop the file: it proceeds unchecked, and the organization's size limit doesn't apply.